# How to control what Claude Code can touch

These steps help you decide which limits on Claude Code's reach to leave at their defaults and which to configure.

1. **Start from what auto mode covers.** A new Claude Code session in the terminal or VS Code begins in auto mode, where commands run without your approval of each one. Dramatic actions, such as a production deploy or a force push over someone's work, are already blocked there.

2. **Know which controls are judgments.** Auto mode's classifier is non-deterministic, meaning that the outcome is a judgment and not a fixed rule of yours. Deny rules and managed settings are deterministic: you configure them, and Claude Code applies them without leaving the matter to the model.

3. **List the rules that cannot have exceptions.** They need not be dramatic. They are usually particular to your project and can be as niche as you like, for example "never edit the generated client in `src/gen/`" or "always run the license-header script after creating a file".

4. **Move those rules into deterministic controls.** Written in a prompt or in `CLAUDE.md`, the instruction file that Claude reads, such a rule is followed nearly every time. Whether it is followed on a particular turn is still up to Claude.

5. **Leave the rest to Claude.** Most of the time that is the better choice. Nearly every guideline has cases where it doesn't apply, and Claude, looking at the real code, is usually better placed to spot them than a rule you wrote beforehand.